A 3D-printing troubleshooter has the Claude API summarize long chats automatically at a set input size. Afterward it puts the last two exchanges back, since they hold exact slicer settings. Those exchanges contain thinking blocks, and the app runs on a model with preserved thinking.

This setup is compaction at a token threshold, a beta feature, with a pause after compaction to reinsert turns. The reinserted turns cannot keep their thinking, so it has to go. There are two ways to remove it. The developer can strip the thinking from the reinserted turns in application code, or let the API drop it with this setting:

```
prefix_mismatch_behavior: "drop_block"
```

Either way, the text of those turns stays word for word. If the troubleshooter must retain the thinking too, compaction on demand (also in beta) allows that under specific conditions.